**Q: Doing our quarterly allowlist audit. Has Anthropic retired any addresses that I should search for?**

Yes. Five outbound addresses, which Anthropic once used to connect to customer systems, have been phased out:

```text
34.162.46.92/32
34.162.102.82/32
34.162.136.91/32
34.162.142.92/32
34.162.183.95/32
```

Each `/32` entry is a single address. Anthropic no longer uses any of them, so delete them wherever they appear in firewall rules or IP allowlists.

If those systems still restrict connections from Anthropic services such as MCP connectors, confirm during the same audit that the current outbound IPv4 ranges are allowed: `160.79.104.0/21` and `153.61.208.0/20`.